No outside deadline is needed to end the comparison of models and effort levels for a Claude app. A team projects the cost of each pairing it has not yet run; if none comes in under the current best configuration, and the extension trigger has not fired, the current best stands as the result. Both conditions are required. This is how the model×effort walk, part of an eval-driven cost-reduction search, stops itself.